If a self-managed GitLab configuration has been removed by an organization admin, the Claude Compliance API feed at `GET /v1/compliance/activities` holds a record of it. The removed configuration is always identified by `gitlab_configuration_id`, which is required, whereas its `display_name`, `hostname` and `port` are optional and might be missing or null. This record has the type `gitlab_configuration_deleted` and the object name `GitlabConfigurationDeleted`.